**ClaudeBot**

ClaudeBot is the Anthropic web robot that collects web content that could potentially contribute to the training of Anthropic's generative AI models. Its purpose is to help enhance the utility and safety of those models. When a site restricts ClaudeBot's access, the restriction signals that the site's future materials should be excluded from Anthropic's AI model training datasets. ClaudeBot is one of three Anthropic robots, alongside Claude-User and Claude-SearchBot.